**Withdrawing a secret from a live session**

A secret can be taken away from a Claude Managed Agents (beta) session while it runs, and no restart is required. The change may lag, and it leaves two things behind. One is the session, which continues until you interrupt it with `user.interrupt`. The other is any token the agent obtained earlier using that secret, which remains in the sandbox. The control that withdraws the secret is archiving or deleting the credential or its vault.